**File Existence Checks pattern**

File Existence Checks is a validation pattern for Claude Code plugin commands, documented in the plugin-dev plugin's command-development reference (`plugin-features-reference.md`, anthropics/claude-plugins-official). The command tests whether the file passed as `$1` exists, printing `EXISTS` or `MISSING`, before it processes the file through the `@$1` file reference. When the file is absent, the prompt tells Claude what to explain.

```markdown
---
description: Process configuration file
argument-hint: [config-file]
---

Check file: !`test -f $1 && echo "EXISTS" || echo "MISSING"`

Process configuration if file exists: @$1

If file doesn't exist, explain:
- Expected location
- Required format
- How to create it
```